The saas-msa-review skill in Anthropic's commercial-legal plugin (claude-for-legal repository) warns that a SaaS vendor can gain AI training rights implicitly when the contract incorporates its privacy policy or terms of service by reference. It calls "The parties agree to the Provider's Privacy Policy as updated from time to time" a training-rights grant waiting to happen. Claude is also told to watch for "service improvement" or "analytics" catch-alls, and for "usage data" definitions that carve logs and telemetry out of Customer Data so that data-use restrictions don't apply.